**Q: I'm trying to judge whether AI features actually win deals. Am I right that Pelanor credits close to half of its new business to its Claude features?**

Yes. Anthropic's case study on Pelanor, a FinOps (cloud cost management) platform, says that Claude-powered features accounted for 40-50% of Pelanor's new business, which it also describes as nearly half. The basis of the number matters when you cite it: the figure is based on what prospects prioritize during evaluations. It also applies to new business specifically. The case study reports it alongside Pelanor's growth from 5 to 50 customers in six months.